A landlord in Staten Island finds a record about his building that he believes is wrong. He has been looking things up through Claude and has three hopes: to correct the entry, to get a ruling that he is in the clear, and to run the same search on a property he owns in another state.

Akil — New York City, the plugin that brings the city's public records into Claude, is not built for those three things. Its access is read-only, so it lets him view public records and doesn't change them. Akil does not make official agency determinations, so nothing it returns counts as a ruling on his building. Its coverage is focused on New York City, so he shouldn't count on it for the out-of-state property. What he can do with Akil is explore the records on his New York City property and permits.